**Background commands that Claude Code starts by itself**

A shell command from a plugin can begin running in the background without Claude making a tool call for it. The trigger may be the start of a Claude Code session, a plugin reload, or the first run of a named skill. Claude Code launches the command itself, outside the sandbox, and the command carries the full permissions of your user. The plugin component that behaves this way is called a monitor.